**Size thresholds and image support in memory `view`**

`view`, the read command of the Claude API memory tool, has two size thresholds. Above 999,999 lines, your handler should return "File {path} exceeds maximum line limit of 999,999 lines." Separately, the tool description given to Claude says that the text view is truncated for files longer than 16,000 characters, so expect follow-up calls with a `view_range` of lines. That description also says `view` displays `.jpg`, `.jpeg` and `.png` files, which means image paths will reach your handler too.